**Can I pass raw PDF bytes as `data`?**

*I read my file in Python and was about to drop the bytes straight into the document block for Claude. A coworker says I'm missing steps.*

Two of them. The `data` field of a base64 PDF source in the Messages API holds an encoded string, so run the raw bytes through `base64.standard_b64encode(...)` and then call `.decode("utf-8")` on what comes back. Open a local file in `"rb"` mode so that `f.read()` returns bytes; a download's `.content` works equally well.

```python
import base64
import httpx2

# From disk
with open("document.pdf", "rb") as f:
    pdf_data = base64.standard_b64encode(f.read()).decode("utf-8")

# From a download (pdf_url is the file's address)
pdf_data = base64.standard_b64encode(
    httpx2.get(pdf_url, follow_redirects=True).content
).decode("utf-8")
```